An admin screen for a ferry-schedule chatbot has a mocked-up button labeled "forget stored prompt," and the developer needs something to wire it to.

Nothing on the Claude API backs that button. Prompt caching, which reuses an already processed prompt prefix, offers no way to clear the cache manually. Cached prefixes expire on their own after a minimum of 5 minutes of inactivity. An entry's minimum lifetime is 5 minutes (standard) or 1 hour (extended), and once that has passed, deletion is prompt but not immediate, so the screen should not show an exact removal time either.

The button is also unnecessary for publishing a new timetable. Cache keys are a cryptographic hash of the prompt up to the cache control point, so only identical prompts can reach a given entry, and a request carrying the revised schedule does not match the old one.